**Q: Pushed again. Claude check says "Code review skipped — no new changes". Can I force one?**

Yes. Post this as a new top-level comment on the pull request:

```
@claude review
```

The title **Code review skipped — no new changes** on the **Claude Code Review** check run means that, after your most recent push, Code Review held on to the result of an earlier review instead of producing another one. The comment requests a review regardless. For it to work, you need write, maintain, or admin permission on the repository, and the command has to open the comment. Afterward, look for the check run's title to read **Code review queued...** or **Code review in progress...**.